**Q: I assumed my request hook on the self-hosted Agent Proxy always sees the entire request body. Does it, even for huge uploads?**

Not with the default setting. Claude Code's self-hosted Agent Proxy shows the request hook at most 64 MiB of a request's body. The `SELF_HOSTED_AGENT_PROXY_HOOK_MAX_BODY_BYTES` environment variable changes that cap, and the proxy reads it at startup. Its value is a whole number of bytes, so 128 MiB is written out like this:

```bash
export SELF_HOSTED_AGENT_PROXY_HOOK_MAX_BODY_BYTES=134217728
```

To have the hook shown every body whole, whatever its size, use `0`:

```bash
export SELF_HOSTED_AGENT_PROXY_HOOK_MAX_BODY_BYTES=0
```

Note that `0` removes the cap. It doesn't hide bodies from the hook.